**Q: I thought our Claude Code managed settings locked down models everywhere, but cloud sessions seem to ignore them. What should we use?**

Managed settings for models, such as `availableModels` in `managed-settings.json`, apply only to local Claude Code sessions in the terminal or IDE. They don't apply to cloud sessions or to Claude Code in Claude Desktop, so what you observed is expected. For consistent behavior across all Claude Code surfaces, Anthropic recommends using model access settings alone. Those are the Claude Enterprise plan controls in Organization settings > Models, and they cover Claude Code in the terminal, cloud sessions, and desktop, with CLI version 2.1.199 or later.